**Four building blocks of a desk, compared**

The Research Desk is the financial edition of Anthropic's Claude Managed Agents workshop for the AI.Engineer World's Fair, found under `research-desk/` in anthropics/cwc-workshops. The coding workshop put one agent on a standing job in a repository. The desk is many agents doing parallel work and pooling their findings in shared memory, coordinated by an agent that the user talks to, with a web console's server doing the orchestrating. Four platform features make that arrangement possible, and each is taught through numbered code stubs called TODOs.

| Feature | What the workshop says it is | Where it is built |
|---|---|---|
| Sub-agents | Ordinary agents that a coordinator lists | TODO 3 gives the filing analyst a multiagent coordinator roster and an attached skill |
| Custom tools | A name plus a JSON schema | TODO 4 defines `dispatch_analysts` for the head of research, and TODO 7 answers its calls |
| Memory | A mounted resource with instructions | TODO 5 attaches the shared memory store when an analyst session is created |
| Outcomes | A description of "done" plus a rubric | TODO 6 implements the `user.define_outcome` kickoff event |

Custom tools and outcomes differ in who does the work. With an outcome, the developer describes the finish line and the rubric, and the platform grades. With a custom tool, the definition holds no implementation and the developer's own server carries out the job. When an `agent.custom_tool_use` event arrives, the platform waits in `requires_action` until that server sends back a `user.custom_tool_result` event.